**We run Claude Sonnet 5 and change instructions mid-chat. What are our choices for keeping prompt caching useful?**

*A teammate said to append a `{"role": "system"}` message so the cached prefix survives.*

Your teammate's technique depends on the model, and mid-conversation system messages are not available on Claude Sonnet 5. On any model without that support, you have two paths:

1. Migrate to a model that supports mid-conversation system messages, then append changes there while the tools and top-level system prompt stay fixed.
2. Stay on the current model and edit the system prompt or tools directly.

The second path invalidates the prompt cache from the edited level on. The order is `tools`, `system`, `messages`, so a system prompt edit invalidates the system and messages caches, while a tool definition edit invalidates all three.